**I assumed Claude has to sit idle while an MCP server grinds through a slow job. Is that still the case?**

Not when the job runs as a background MCP task. In that arrangement Claude hands the long-running job to the MCP server, keeps working, and gets the result back once the task is ready. The requirement is a connector that supports tasks, which is what lets an MCP tool call start the job in the background. Background MCP tasks run in new chats in the unified Claude experience and in Claude Code on the web.